An additional install of a Claude Enterprise MCP tunnel is a further deployment of the stack for a tunnel that already exists. The Owner leaves **Create tunnel** alone, opens the existing tunnel's page in claude.ai, and creates a new connect token with a name that refers to this install. A full setup isn't the route when all you need is one more host beside a running Docker Compose install. That case follows the "add a host" procedure, which copies the first host's files.